**Q: I've just replaced a handoff with a subagent tool. How do I score the change in Anthropic's single-agent-loop-kit, and against what?**

Step 4 of the kit's skill runs the eval as the next variant, meaning the next scored version of the system. Write `change.md` in that variant's directory, with a first line that says what changed. Then compare with the last variant that was kept:

```bash
python3 <skill folder>/scripts/compare.py .claude/hillclimb/<flow> <last kept variant> <this variant>
```

The arguments are the flow's directory under `.claude/hillclimb/`, the last kept variant and the new variant, in that order. The comparison includes "Paths that changed", which shows whether tasks now take a different route.